**A Cowork session and a project, reported side by side**

Take a Cowork session that belongs to no claude.ai project and has `cost_code` set to `CC-4410`. Its usage counts toward `CC-4410`, the value on the session itself, and a standalone chat or Claude Code session is treated the same way. Usage that happens in a project follows the value set on that project. This split is how the Usage and Cost Analytics API handles chat and session tags, in beta for eligible Claude Enterprise organizations.